Connecting Claude to an account that the person never saw on screen is an outcome your connector has to block in sign-up with Claude, a Beta Service. Someone can manipulate a browser into the wrong login, and an emailed sign-in link is one method. Compare the session's logged-in account with the one that your permission screen displayed, and if they differ, redisplay the screen for the logged-in account or show your login page. The comparison relies on putting the displayed account's ID in the allow form.